**I last read the Model Context Protocol Governance Working Group charter right after its approval in October 2026. Was anything changed later that year?**

Yes. On 2026-12-17, the MCP Governance Working Group charter was updated to match its change routes and pull request access to current policy. That Changelog entry followed the Core Maintainers' approval on 2026-10-11. The charter's authority table shows which route each type of change takes. On pull requests, the charter states that creating them on the specification repository is limited to members of the `modelcontextprotocol` GitHub organization. Working Group Members outside that organization draft from a fork or a repository owned by the group, and an organization member in the group opens the pull request and names the author.